Two pages hold the output of the parameter-fixing workflow in Anthropic's bio-research plugin. The opening element is a table where a scientist states, for the project's system, question, tool and application, the status of each, the strategic reason behind it, and how flexible it is. That inventory leads the first page, "Current State and Analysis," of the Parameter Strategy Document that the plugin's Parameter Fixation Strategy reference specifies as its deliverable.